A question about who publishes most on a subject calls for a map of the field. Claude can build one from OpenAlex, an index of scholarly research, showing the growth in output on the topic together with its leading funders, journals, countries, institutions and authors. In the OpenAlex plugin listed in the Claude marketplace, this work belongs to the skill called research-landscape.